Rosa, a backend developer, joined a team last month and needs to stop clients from flooding the company's public API. She has spent an hour hunting through folders, convinced she must hand Claude Code a list of files and a numbered plan before it can help.

That preparation is unnecessary. The Claude Code prompt library recommends describing the outcome rather than the steps: say what you want, and let Claude find the files. Her whole request fits on one line:

```text
add rate limiting to the public API and make sure existing tests still pass
```

This prompt works without naming a single file path. It states the result she wants, rate limiting on the public API, and one condition, that the existing tests keep passing. Locating the code to change is left to Claude.